# Timeline: a C# coding assistant loses its stream in a tunnel

A developer on a train uses an assistant built on the C# SDK thread helper, with message threads (beta, header `message-threads-2026-08-12`) and `claude-opus-5-5` on the Claude API.

**09:02.** The app streams turn six with `thread.SendStreaming(...)`. One text block and a tool call finish before the connection drops.

**09:03.** No request goes out. The helper keeps the finished blocks and whatever text arrived, and it never retries a dropped stream on its own.

**09:05.** The signal returns, and the app has two options. `Send()` with no messages resends the interrupted turn. Otherwise the app moves on, and because the kept part ends in a tool call, its next message must answer that call. The app runs the tool and sends the result.

**09:06.** That turn is a new create request with the full conversation. The `cache_control` breakpoints on earlier turns are missing from it, because the helper leaves them out whenever it sends those turns again, including in a replay or the first turn of `thread.Fork()`. The newest messages, `system`, `tools` and top-level `cache_control` go out as given.

**A different ending.** Had the request used a strict tool or a JSON output format, the app would not run the kept call. It would create a new thread that omits the response and ends with the user's last message, first removing the kept `assistant` message from `messages` in `thread.Params` if the params end with it.

**With async tools.** A replay by the helper resends a `tool_result` block with `status: "running"`, and a later block for such a call, as the app sent them.